**TypeScript: wording and timing for the "show me your workflow" message**

*Using the TypeScript SDK with Claude Managed Agents. Is there a fixed phrase for getting a dynamic workflow printed, and when do I send it?*

Send it after the work is done, meaning no workflow run is open and the session has gone idle with `end_turn`. The second sentence matters, because a new run would come with a new workflow:

```typescript
await client.beta.sessions.events.send(session.id, {
  events: [{
    type: "user.message",
    content: [{
      type: "text",
      text: "Print the workflow that you started the run with, word for word, in one code block. Do not start another run.",
    }],
  }],
});
```

Managed Agents is in beta, and the SDK sets the `managed-agents-2026-04-01` header on this call automatically. The message costs a paid turn, and the reply is the agent's copy of the workflow, not a record.